# Questions and answers: reading Claude Compliance API activities accurately

These answers concern activities returned by `GET /v1/compliance/activities`, the Compliance API's activity feed.

**An artifact shows `claude_artifact_organization_pin_updated` with `action` set to `"pinned"`. Can more people open it now?**
No. The pin makes members see the artifact first among the organization's shared artifacts, and it leaves access as it was. Removal of the pin is reported through the same activity type with `"unpinned"`, and `"unspecified"` is the third possible value.

**Does `claude_artifact_partner_send_requested` prove that a copy exists in a partner application?**
It proves only that a member used "Send to" on an artifact and asked Claude to make that copy. The activity is the same whether or not Claude produced it. The reverse inference fails as well: these requests are reported by the member's Claude app, and some may never be recorded.

**A `claude_artifact_type_default_updated` activity lists two artifact IDs. Which is which?**
The ID in `type_claude_artifact_id` belongs to the published artifact that defines the template whose default changed, such as the design-system template. The ID in `claude_artifact_id` belongs to the artifact that became the default or, when the default was cleared, to the one that had been the default up to that point.

**How does a refused attempt to open a conversation appear?**
When a user is denied access to a Claude.ai chat conversation, the feed holds a `claude_chat_access_failed` activity (`ClaudeChatAccessFailed`). Its `claude_chat_id`, in a form like "claude_chat_01Ab...", identifies the conversation the user could not reach.